An address beginning with `https://`, a unique identifier, and a type are the minimum needed to describe a remote Model Context Protocol server to Claude's Messages API. All three are strings, and the only type available at present is `url`. In Python they look like this:

```python
mcp_servers=[
    {
        "type": "url",
        "url": "https://example-server.modelcontextprotocol.io/sse",
        "name": "example-mcp",
    }
]
```

These values fill `url`, `name` and `type`, the required fields of an `mcp_servers` entry in the beta MCP connector.